# The oc-status skill: weekly check-ins with outside counsel

In-house litigation counsel often own many matters at once, most of them run by outside firms. The litigation-legal plugin in Anthropic's GitHub repository anthropics/claude-for-legal includes a skill called oc-status for one recurring chore in that job. "OC" stands for outside counsel. The skill generates weekly status-request email drafts across the active portfolio of matters. Each matter gets one markdown draft, and Gmail drafts are added when the Gmail MCP is available. The Gmail MCP is an integration server that users configure in their own environment, since the plugin does not bundle it.

The skill gives its own rationale. Writing the same request every week across 5–15 matters is "mechanical cognitive tax," because three things stay consistent. The content covers status, decisions pending and a budget check. The audience is the outside counsel lead partner. The tone follows the house style for directing outside counsel. The skill therefore does the drafting, and counsel reviews and sends.

Consistent tone does not mean one tone for every department. Some legal departments write formally, in a "dear counsel" register, while others use first names and bullets. The skill tells Claude to match whichever outside counsel directive style the plugin's `CLAUDE.md` records.

Users invoke the skill as `/litigation-legal:oc-status` when they want OC status requests, weekly check-ins, or per-matter status emails drafted from the portfolio log. It does not run on a timer by itself. Automated scheduling requires a scheduled-tasks integration that is not bundled, so a weekly cadence depends on a recurring reminder to run the command. Gmail drafts are conditional as well: Claude is told to create them only when the Gmail MCP is authenticated, and otherwise to produce markdown alone and note that in the run summary.